**Troubleshooting: the Claude Code policy in effect isn't the one you expected**

These entries apply to organizations on Claude for Teams or Claude for Enterprise that use server-managed settings (delivered from Anthropic's servers), endpoint-managed settings (deployed to devices by MDM or managed settings files), or both. Begin by running `/status` in a Claude Code session to see which managed source is active.

**A key in the device's managed settings seems ignored.** Server-managed settings outrank endpoint-managed ones. Claude Code's default is to pick a single managed source by rank and read keys from that source, apart from per-key exceptions. To apply every source, compose the managed sources.

**You cleared server-managed settings, but the old policy persists.** Cached settings stay on each machine until its next successful fetch. Keys that apply only at startup, such as `model`, remain in effect until the developer restarts Claude Code.

**A developer's `--settings` value or personal settings file has no effect on a key.** Both kinds of managed settings sit in the highest tier of the settings hierarchy, so a managed key wins over the same key from the user, apart from the exceptions to managed settings precedence.

**A developer's own allow rules work alongside yours.** This is expected. Users' allow rules merge with the managed ones until you lock the list.

**A `managed-mcp.json` file still governs MCP servers after you adopted server-managed settings.** Claude Code reads that file from its system path separately from the managed settings tier, so it continues to apply. The file itself can't travel through server-managed settings, where the MCP policy keys to deliver are `allowedMcpServers` and `deniedMcpServers`.